**Lost reasoning and a shortened cache: the price of dropping**

When earlier reasoning vanishes from what Claude can read, it may have to derive that reasoning again, which means more output tokens. A harness that alters history each turn can pay this each turn. On the Claude API, everything in the prompt cache from the first dropped `thinking` block onward is invalidated too, and quality and latency may shift. None of this repairs the history edit that started it. These are the side effects of keeping requests alive with `prefix_mismatch_behavior: "drop_block"`, part of the `thinking-binding-controls-2026-08-01` beta.